**Q: What URL returns a flagged message on Google Cloud, Anthropic managed?**

Get Review Item, the beta Compliance API endpoint that returns a message Anthropic flagged for your organization to review, is reached there at:

```
https://claude.googleapis.com/v1/projects/$ANTHROPIC_GOOGLE_CLOUD_PROJECT/locations/global/claudeOrganization/invoke/v1/compliance/review/items/$ITEM_ID
```

The host is `claude.googleapis.com`, followed by your Google Cloud project, the location `global`, and `claudeOrganization/invoke`. The endpoint's usual path, `/v1/compliance/review/items/{item_id}`, comes after that prefix, so `v1` appears twice in the URL. Put the message's ID (such as `msg_...`) in `$ITEM_ID`. The curl example sends a `GET` with `anthropic-version: 2026-10-21` and a Google access token as the bearer credential.